**What does the /chronology skill read before it starts, whichever mode I'm in?**

In both `--matter` and `--documents` mode, the `/chronology` skill from the litigation-legal plugin in Anthropic's claude-for-legal GitHub repository tells Claude to load three things: the plugin configuration file CLAUDE.md, any earlier `chronology.md` for the matter, and any files you upload or paths you give during the session. Different headings of CLAUDE.md serve different purposes. `## Outputs` supplies the work-product header, and `## Decision posture` supplies the rule for flagging privilege. For in-house counsel, `## Landscape` lists the document sources. For a firm associate, `## Case theory` and `## Document review` give the review platform and the custodians.